**Q: Somebody in my meetup group mentioned "Build with WordPress" for Claude. What is it, exactly?**

Build with WordPress is a plugin listed in the Claude plugin marketplace on claude.com. Its listing describes its purpose as crafting production-grade WordPress sites and applications, and gives its range as "Everything from themes and plugins to commerce and deployment." That range spans design work such as themes, functional additions in the form of WordPress plugins, selling through an online store, and getting the finished site deployed. The word "plugin" does double duty here: Build with WordPress is itself a plugin for Claude, and WordPress plugins are among the things it helps you build.